A new marketing coordinator at a bicycle shop has just added an analytics plugin to Claude and needs to link the shop's accounts. A few weeks later she forgets whether the second website was ever linked, and wonders how close she is to her plan's limit.

Adspirer Marketing Analytics has a command for each moment. On day one she runs:

```
/setup
```

It connects her ad platforms, Google Analytics 4 (GA4), Search Console and Tag Manager, lets her choose what to report on, and gives a first read-only look. Weeks later she runs:

```
/status
```

According to Adspirer's listing, this shows which ad accounts, GA4 properties, Search Console sites and Tag Manager containers are connected, and how much of her plan's usage is left.